**`next_page` in the List Agent Versions (Amazon Bedrock) response**

`next_page` is a response field of List Agent Versions (`GET /anthropic/v1/agents/{agent_id}/versions`), a beta Managed Agents endpoint of the Claude API on Amazon Bedrock. It is an optional string or null that holds an opaque cursor for the next page of versions. A cursor matches this pattern:

```
^page_[A-Za-z0-9_-]+$
```

When there are no more results, `next_page` is either null or omitted from the response.